**Extending Claude Code**

Claude Code supports five kinds of extension: skills, hooks, MCP, subagents, and plugins. They do not all work the same way. A skill is a non-deterministic instruction: the model reads it and decides what to do with it, so following it is likely but not guaranteed. A hook is deterministic, because the Claude Code harness applies it instead of leaving it to the model. Subagents let Claude delegate independent work in parallel while the main conversation stays focused, at the cost of extra tokens. MCP, an open standard, and plugins complete the set.